A `BiConsumer<String, Boolean>` named `confirm` makes a reusable helper for answering paused Claude Managed Agents tool calls with the Anthropic Java SDK's beta API. It accepts a tool-use ID and a flag, then sends `Result.ALLOW` for true and `Result.DENY` for false. The stream loop invokes it as `confirm.accept(call.id(), approve(event))`, where `call` is the tool-use event and `approve` is a decision function the developer writes.

```java
BiConsumer<String, Boolean> confirm = (toolUseId, allow) ->
    client.beta().sessions().events().send(session.id(), EventSendParams.builder()
        .addEvent(BetaManagedAgentsUserToolConfirmationEventParams.builder()
            .toolUseId(toolUseId)
            .result(allow
                ? BetaManagedAgentsUserToolConfirmationEventParams.Result.ALLOW
                : BetaManagedAgentsUserToolConfirmationEventParams.Result.DENY)
            .build())
        .build());
```